There are two routes to preparing your Anthropic organization to accept identity tokens from GitHub Actions workflows. One is to send the federation issuer and federation rule values to the Admin API. The other is a guided wizard that registers GitHub as the issuer and sets up both a service account and a federation rule; the issuer and rule values are the same either way. To reach that Workload Identity Federation wizard, visit `platform.claude.com/keys/workload-identity` in the Claude Console, click **Connect workload**, and pick the **GitHub Actions** tile.